**`extract_plan_from_xml` in the Claude Cookbook chief of staff agent**

`extract_plan_from_xml` is a Python helper that pulls a plan out of text produced by a Claude Agent SDK agent in plan mode, where the agent plans without executing. It searches for content between `<plan>` tags and returns it only when the stripped result is longer than `min_length`, which defaults to 200 characters. Otherwise it returns `None`.

```python
import re

def extract_plan_from_xml(text: str | None, min_length: int = 200) -> str | None:
    if not text:
        return None
    match = re.search(r"<plan>(.*?)</plan>", text, re.DOTALL)
    if match:
        extracted = match.group(1).strip()
        if len(extracted) > min_length:
            return extracted
    return None
```